**When does `cd` stick between Bash commands in Claude Code?**

*Sometimes Claude's next command runs in the folder it moved into, sometimes not. What's the rule, and can I turn it off?*

In the main session, a `cd` run through Claude Code's Bash tool affects later Bash commands only when three conditions all hold. The command exited 0, it wasn't left running in the background, and it ended inside the project directory or an additional working directory (an extra directory the session works in). For example, `cd packages/api && npm test` doesn't carry the new directory forward when it exits non-zero.

To disable the carry-over altogether, set this environment variable:

```bash
CLAUDE_BASH_MAINTAIN_PROJECT_WORKING_DIR=1
```